Pulling the Activity Feed for all the linked organizations of a Claude Enterprise parent organization with one new key takes more than selecting `read:compliance_activities`. The location where the Enterprise Admin API key gets created matters as well, for this and every other Compliance API scope. All linked organizations are reached only when the new key is created at admin.claude.com.